During a pilot move of Claude Desktop from a cloud provider to Claude Enterprise, a designer signs in with her personal Claude account out of habit and reports that none of her history came over. Amara, the administrator, wants to prevent a repeat.

Nothing migrates into a personal account or another organization. The optional key `forceLoginOrgUUID` closes that path. Amara sets it to the same organization ID as `importThirdPartyHistoryIntoOrgUUID`, the key that names her organization for the migration, and the app then blocks Claude accounts outside that organization. On Windows, in an elevated PowerShell window:

```powershell
reg add "HKLM\SOFTWARE\Policies\Claude" /v forceLoginOrgUUID /t REG_SZ /d "YOUR-ORGANIZATION-UUID" /f
```

If Amara keeps the cloud provider keys and users click **Sign in with Claude Console**, she must also add the ID of each allowed Claude Console organization to `forceLoginOrgUUID`.